Learners using a flashcard builder often type a follow-up right after the agent halts. The developer needs to know whether the deck-building jobs survive it.

On the primary thread of a Claude Managed Agents (beta) session with async tools, those jobs are scripts, and the stop decides the outcome. An `exhausted` error is a `session.error` event whose `retry_status` has the type `exhausted`.

| Stop | Next message |
| --- | --- |
| Budget | Gets a 400 error |
| Refusal, `billing_error`, tool use limit, compaction limit, or another `exhausted` error from a model request | Leaves scripts open |
| Another `exhausted` error from outside a model request | Ends scripts |

The last row applies only if the message comes before the thread goes idle, and a script that waits only on you stays open. It doesn't cover an error that comes as a thread starts to run again.